**How do I test a different model or effort level in Claude Code without touching my saved config?**

Set the value when you launch `claude`, and nothing gets saved. Claude Code offers three ways:

* Pass `--settings` with JSON, inline or as a file path. It can't set `Managed` or `Global config` keys, or some user settings keys such as `prependPlugins`.
* Use the key's own flag, if it has one. `--model` corresponds to `model`, and `--effort` corresponds to `effortLevel` and `modelSettings`.
* Export the key's paired environment variable before you run `claude`. For `model`, that variable is `ANTHROPIC_MODEL`.

For your case, `--model` and `--effort` are the most direct fit.